**The server side of an MCP App**

An MCP App, the interactive UI an MCP server renders inside a Claude conversation, has two parts on the server. One is a resource whose URI uses the `ui://` scheme and whose content is the HTML to render. The other is a `_meta.ui.resourceUri` field on the tool, pointing at that resource. In JavaScript, one constant can hold the URI for both parts:

```js
const DICE_UI = 'ui://quickstart/dice';

// in the tool's config
_meta: { ui: { resourceUri: DICE_UI } },
```